A warehouse supervisor has "see the Northern Lights" saved in a goals app that Claude built for him, and it has sat there untouched. Whenever he tries to plan it, he opens a chat and retypes the background from memory.

He can ask Claude to give the app a button that writes that opening message for him. The request might read: "Add a 'Make this happen' button on each saved card. When I click it, show me a prompt I can copy into a new Claude chat." He should specify that the prompt include the experience's name and his description, then ask Claude for help researching how to accomplish it. Clicking the button gives him a ready-to-use, pre-filled prompt to paste into a new conversation for planning.